The maker of a Claude-powered coding assistant is asked a practical question by a customer that holds its own Amazon S3 bucket: once our responses to review cases are in the bucket, can Anthropic's access alter them?

The Enterprise Frontier Safeguards (EFS) template for a customer-held bucket settles this in the review role, the IAM role `anthropic-efs-${RoleDigest}-review`. What Anthropic may do depends on the prefix:

- Under `review-cases/`, the role writes, reads and lists review cases.
- Under `review-summaries/` and `review-notices/`, it writes summaries and notices.
- Under `review-responses/`, it reads and lists the customer's responses.

A separate removal session can delete cases, summaries and notices, but no grant lets the role write, change or delete a response. The review role also cannot read a transcript. The developer can show the customer the published review copy of the template, which contains the role's full policy.